The identifier `text_editor_20241022` marks the initial release of the text editor tool, which Anthropic shipped on October 22, 2024, with Claude Sonnet 3.5. That model has since been retired. The first version gave Claude the means to view, create and edit files, and it did so through five commands: `view`, `create`, `str_replace`, `insert` and `undo_edit`. The last of these was later removed in `text_editor_20250429`, the Claude 4 release.